Claude Startups, Anthropic's program for early-stage founders, sorts its events into three kinds. "From Anthropic" covers Founder House, Founder Days, Builder Days, and hackathons hosted by Anthropic's team. "From the community" covers meetups and demo nights organized by founders building with Claude. "From anywhere" covers livestreams, AMAs (ask-me-anything sessions), and on-demand sessions that people can watch on their own time.